Once a Claude Messages API stream is open, its events still have to be collected into a complete `Message` object, and the Anthropic SDKs supply a helper for that job. Java and PHP share the name `MessageAccumulator`. Rust uses `.accumulate()`, Go uses `message.Accumulate()`, and C# uses `.Aggregate()`. In Ruby it is `stream.accumulated_message`, in TypeScript `stream.finalMessage()`, and in Python `stream.get_final_message()`. This is the SDK's message-accumulation helper.